**Roles, Groups and Members pages for auditing admin access in Claude Enterprise**

Organization settings > Roles shows the admin permissions each custom role grants in a Claude Enterprise organization. Organization settings > Groups shows which groups are assigned to each role and who belongs to them. Read together, the two pages reveal who holds admin access through custom roles. For a specific member, look up their groups on Organization settings > Members, then check the roles those groups are assigned to.